**Q: I figured Claude Tag only reacts when something breaks or gets stuck. Can it suggest work on its own, and does it pick its own goal?**

A: It can propose work, but the goal comes from a person. For an ongoing job in Claude Tag, the goal is the channel's north star, meaning one measurable outcome that a person sets. An example is "we launch on October 14 with no open blockers." With a goal like that to work toward, Claude can propose work and not only respond when something is stuck. State the goal in your message to Claude, together with what it owns and which decisions it should check with you on.